Priya, a platform engineer, inherited a deploy pipeline whose notes mention `fdrl_01SDCCSbTxrXDpWc1phhtcfK` with no explanation. She wants to see what sits behind that one identifier.

The value is the ID of a workload identity federation rule, an authorization rule that binds an external OIDC identity to Anthropic. The Claude API's Get Federation Rule endpoint, `GET /v1/organizations/federation_rules/{federation_rule_id}`, retrieves a single rule by its ID and returns it as a `FederationRule` object, which suits a case where the ID is already known.

```bash
curl https://api.anthropic.com/v1/organizations/federation_rules/fdrl_01SDCCSbTxrXDpWc1phhtcfK \
    -H 'anthropic-version: 2026-10-21' \
    -H "Authorization: Bearer $ANTHROPIC_API_KEY"
```

The bearer value has to be an OAuth access token with the `org:admin` scope. Admin API keys are not accepted on this endpoint.